The Microsoft Ads Optimizer plugin from Automations.app comes with 11 agent skills. Its Claude marketplace listing describes every one of them as read-only. Among them are skills for auditing Microsoft Advertising accounts, building an action plan, drafting ad copy, evaluating budgets and bidding, checking conversion tracking and designing experiments.